**Q: Do my Claude Code hooks still fire when a subagent uses a tool? What about cloud sessions?**

Hooks run in both places. For subagents, hooks from settings files, managed policy settings, and plugins run on the subagent's tool events, such as `PreToolUse` and `PostToolUse`. Claude Code passes JSON input to each hook handler, and your handler can read the `agent_id` and `agent_type` fields to identify the subagent.

Cloud sessions come with a catch: they don't read your local `~/.claude/settings.json`. A hook that you defined only in that user-level file on your machine won't be loaded from it. Check what carries over from your setup to see which hooks reach a cloud session. For a self-hosted environment, check how each session's config is assembled.